**TestDino MCP server requirements**

The TestDino MCP server, which gives AI agents access to TestDino test data, has four compatibility points. The AI agent can be any MCP-compatible client. The user needs a TestDino account that has workspace access with a project. Transport is remote MCP over HTTPS, at `mcp.testdino.com`. Authentication uses OAuth 2.1, carried out by signing in with the TestDino account.